**How the MCP tunnel containers are locked down**

No root user, no writable container filesystem, no Linux capabilities and no privilege escalation: those limits apply to the `setup`, `cloudflared` and `mcp-proxy` containers in the reference Docker Compose deployment of Claude Platform MCP tunnels (research preview). Each image is also fixed to a SHA-256 digest. In the order just listed, the limits come from these compose keys, repeated in all three services:

```yaml
    user: "65532:65532"
    read_only: true
    cap_drop:
      - ALL
    security_opt:
      - no-new-privileges:true
```